A developer runs a recipe-suggestion app on an older Claude model and wants a smaller bill at the same quality. She has an eval (a scored test set) and plans to spend the first week rewriting the system prompt, then pick a new model afterwards.

That order wastes the week. In an eval-driven cost-reduction search for a Claude-powered app, prompt hillclimbing, meaning repeated rounds of editing the prompt and scoring the result, is Step 3, and it starts only once the model is frozen. Prompt wins do not transfer across models, so edits tuned on the old model may earn nothing on its replacement.

She should first finish the model × effort walk, which tests combinations of model tier and effort level against her quality floor. Once that walk settles the model, she holds it fixed and runs the prompt loop there.